Code that creates a fresh agent on every run, or that tries to set a `system` prompt on a session, has the structure of Claude Managed Agents (beta) wrong. An agent is created once, holds the `model`, `system`, and `tools` settings, and is referenced later through its ID. Sessions are the per-run part, and those three fields never belong on them. This mandatory arrangement is written as the Agent (once) → Session (every run) flow.